**Q: Does order matter when I deploy the Agent Proxy to Kubernetes? I normally delete and recreate Services freely.**

Order matters when the Service's address is recorded somewhere else. For Claude Code's self-hosted Agent Proxy (public beta), create the Kubernetes Service first if its IP address goes in the proxy's listener certificate or in the runners' hosts entries. In the example deployment, you apply the namespace, ServiceAccount and Service manifests and note the Service's cluster IP before the later steps.

After that, keep the Service rather than recreating it. A new Service can get a new address, which would no longer match the one in the certificate or hosts entries.